**The `tools` list with two toolset instances**

`tools`, the tool runner argument in the Claude Python and TypeScript SDKs, can hold a browser toolset instance and a computer toolset instance together. Both toolset classes are in beta. The tool runner is the SDK helper that runs the agentic loop. Every call that Claude makes is labeled with a `toolset_name`, either `browser` or `computer`, and the runner uses that label to hand the call to the right instance.

```python
tools=[browser, desktop]
```

Here `browser` is your browser toolset instance and `desktop` is your computer toolset instance.